**Connectors: claude.ai's MCP servers inside Claude Code**

An MCP (Model Context Protocol) server links Claude to an external system such as an issue tracker or a database. When such a server is added in claude.ai, it is called a connector. Connectors carry over to Claude Code automatically, on one condition: the authentication method that Claude Code is actively using must be a claude.ai subscription login.

Setup takes place in claude.ai. A user adds the server at claude.ai/customize/connectors and finishes whatever authentication it requires there. On Team and Enterprise plans, an Owner can add servers for the organization. Back in Claude Code, one command shows and manages them:

```text
/mcp
```

Entries that come from claude.ai carry indicators of that origin in the list.

Not every connector was added by a person on the account, because Anthropic supplies some itself. On accounts where Claude Docs is available, the list includes `claude.ai Claude Docs` with no setup at all, and Claude uses it when a user asks for a document meant for other people. That one connector can be turned off by itself.

Some entries show the label `managed`, both in `/mcp` and in the `/plugin` manager. Claude Code applies it when the organization manages the connector's authentication in claude.ai. The label changes nothing about how Claude Code connects to the connector, and the organization's tool controls are applied the same way as for a connector without it.